**Q: Which tool names does the Invezgo connector expose for ownership, brokers and company info?**

The Claude marketplace listing for Invezgo, a connector for Indonesia Stock Exchange (IDX) data, shows its tools by name. Sorted roughly by what the names suggest, they include:

- Ownership: `above-five-percent`, `above-one-percent`, `insider`, `free-float`
- Brokers and inventory: `broker-stalker`, `broker-stalker-list`, `candle-brokers`, `inventory-broker`, `intraday-inventory`
- Flow and trading activity: `flow-of-funds`, `footprint`
- Company information: `financial`, `disclosure`, `calendar`, `information`

These fifteen are only part of the list, which also has chart and batch tools. According to the listing, all of the connector's tools are read-only.